# Team chat excerpt: three surprises on a first investigation

Two engineers discuss a Safety Case, a case from Anthropic that lists flagged messages. Their organization uses Claude Platform and the beta Safety Cases API.

**Tomas:** I signed in for the staging workspace, yet I could read a flagged message from production. Did I misconfigure something?

**Lena:** No. An access token with the `flagged_messages:read` scope covers every workspace in its organization, whichever workspace you got it for. You could obtain it because you have the admin role in our Claude Console organization.

**Tomas:** One listed message returns 404. It came from a session on Anthropic's Claude Managed Agents service, and I need the session's ID.

**Lena:** That happens for some flagged messages from those sessions. Open the message's Transcript file in the workspace's Case bucket and take the ID from there. When a read does succeed, the ID is in `details.content`, and you find it as you would in a Transcript file.

**Tomas:** Last one. My unrelated API scripts on this laptop started failing after I signed in.

**Lena:** The sign-in made `flagged-messages` the active profile for every client on your computer. That profile's token can only read flagged messages, so other requests that use it fail. Once you have finished reading, run this and switch back to your previous CLI profile:

```bash
ant auth logout --profile flagged-messages
```

**Tomas:** And on the spare laptop, where that is the only profile?

**Lena:** Run `ant auth logout --all` there instead.